When an alert fires, on-call engineer Wei Lin spends the first stretch working out when the trouble began and what changed. She would rather find that groundwork already done.

Claude Tag offers an alert investigation routine, a scheduled job in which Claude checks the alerting dashboard and posts a first pass at diagnosis for anything new. It needs a monitoring connection such as Datadog or PagerDuty, and a routine uses the connections of the channel where it is set up. Wei Lin sends this in the on-call Slack channel:

```text
@Claude every two hours, check the alerting dashboard against its last state. For anything new, post when it started, what changed around then, and what to look at first.
```

The routine posts only when something changed, not on every check. She can tighten the interval to once an hour at most.